**Fast mode disappeared when I switched models**

*My Claude Managed Agents agent ran in fast mode. I updated it to a newer model with only the ID and an effort level, and now the speed reads `"standard"`. I thought settings carried over.*

They don't carry over on a model change. An update to a new model replaces the entire `model` value, and an omitted `speed` becomes `"standard"`. To keep fast mode in Claude Managed Agents (beta), set `speed` to `"fast"` in the `model` object that you send. In Python, with `new_model_id` holding a model that supports fast mode:

```python
updated_agent = client.beta.agents.update(
    agent.id,
    version=agent.version,
    model={"id": new_model_id, "speed": "fast"},
)
```

Add your other settings to that object too. Fast mode runs at premium prices, and if the new model doesn't support the setting, the API returns a 400 error and leaves the agent as it is.